`externalEditorContext` is listed in Claude Code's `/config` menu under the label **Show last response in external editor**. The key makes the buffer opened by `Ctrl+G` start with Claude's previous response as comment lines. It can also be enabled by editing `~/.claude.json`:

```json
{
  "externalEditorContext": true
}
```

Its scope is global config, so Claude Code ignores it when it is written in `settings.json`.